**`prompt.submit` attachments from Claude Code mods**

`prompt.submit` is a point at which a Claude Code mod can attach content. Claude Code 2.1.318, released on November 4, 2026, changed where that content is placed in the conversation. Before the change it went out as a system message. After the change, whatever the mod attaches at `prompt.submit` stays in the user's turn.